`defaultEnabled` can be set in two places for a Claude Code plugin: the plugin's manifest, which is the `plugin.json` file in its `.claude-plugin/` directory, and the marketplace entry that lists the plugin. If both set it, the marketplace entry's value overrides the manifest's. This order is fixed, so it holds whether the entry's `strict` field is `true` (its default) or `false`. The manifest below sets the field to `true`, and an entry that sets `"defaultEnabled": false` overrides it.

```json
{
  "name": "deploy-tools",
  "defaultEnabled": true
}
```